To show an upcoming event next to the team's own stance, each calendar row records Long, Short or Neutral under Our Positioning. The row also carries an H, M or L rating for Impact and a Type of Earnings, Corp, Industry or Macro, plus Date, Event, Company/Sector and Notes. The header reads:

```
| Date | Event | Company/Sector | Type | Impact (H/M/L) | Our Positioning | Notes |
```

This table is Step 3, "Calendar View", of `catalyst-calendar`, an equity-research skill in Anthropic's anthropics/financial-services repository.